To make a function usable as a tool with the Claude API, you give Claude three kinds of information. Claude needs a clear, descriptive identifier like "get_weather", which goes in `name`. It needs an account of the tool's job, the situations that call for it, and its return value, which goes in `description`. Finally, it needs the function's arguments laid out as JSON Schema, a data validation format, which goes in `input_schema`. Together these three fields make up the complete tool specification.